**Why a fix to `resource` can take up to 24 hours on an MCP tunnel**

A corrected `resource` value, or any other fix to OAuth metadata, can stay unused for as long as 24 hours in Claude Enterprise when one of two metadata reads fails. Those two reads cover the MCP server and the authorization server. With both working, a sign-in refreshes any copy older than 5 minutes. This pairing comes from the way Claude stores the two documents jointly, which applies to MCP tunnels that use split metadata or a Tunnel OAuth configuration.